# Worked Example: A Meeting Window With One Popped-Out Participant

Suppose a Windows application built on the Zoom Meeting SDK needs an ordinary main meeting view, plus one participant shown in a separate window that the application draws. The Meeting SDK (Windows) skill in the partner-built Zoom plugin, kept in the anthropics/knowledge-work-plugins repository, names this as a use case for its hybrid approach.

Hybrid joins the skill's two basic methods, which differ in who renders the video. SDK-rendered UI uses `ICustomizedVideoContainer`, and self-rendered UI uses `IZoomSDKRenderer` with raw data. Since both depend on Custom UI mode, a single flag serves the whole application.

1. Initialize the SDK with `ENABLE_CUSTOMIZED_UI_FLAG`.
2. Create an `ICustomizedVideoContainer` for the main view. The SDK renders here and the application handles layout.
3. For the participant to be popped out, also call `createRenderer()` and `subscribe()` to receive raw data. Raw frames do not flow until `IMeetingRecordingController::StartRawRecording()` has been called.
4. Leave both running. SDK rendering and raw-frame capture can operate simultaneously.

In the result, the application has raw pixel access, and can apply custom filters or effects, for the selected user, while the rest of the meeting appears through the SDK-rendered container.

The same steps support the other hybrid uses that the skill lists. An application can capture raw frames for a watermarked recording while the main window stays SDK-rendered, or apply computer vision to one participant's feed while showing the others normally.